**Q: I figured a fallback credit token would be good on any Claude model that I retry with. Wrong?**

Wrong, unfortunately. With fallback credit (beta on Claude Platform, header `fallback-credit-2026-07-01`), a token from a refusal is redeemable only on a model that is a permitted fallback model for that refusal. A retry on any other model gets a 400 `invalid_request_error`, with your model's name in place of `{model}`:

```text
fallback_credit_token: is not valid for model `{model}`
```

Two fixes are available. Switch the retry to a permitted fallback model and keep the token, or stay on the model that you picked and drop the token from the request.